**I'm fairly new to the Anthropic Python SDK. If I pass `limit=20` when listing plugins, does my loop stop after twenty?**

It keeps going. When you iterate over the result of `client.organization.plugins.list(...)`, the Python SDK automatically fetches more pages as needed, so the `for` loop continues past the first page without any paging code from you.

```python
client = anthropic.Anthropic()

plugins = client.organization.plugins.list(owner_type="organization", limit=20)

for plugin in plugins:
    print(f"{plugin.id}: {plugin.name}")
```

Here `owner_type="organization"` restricts the output to organization-owned plugins, and each item exposes fields such as `plugin.id` and `plugin.name`. The method calls `GET /v1/organizations/plugins` in the Plugins API, which is for Claude Enterprise organizations only and needs an Enterprise Admin API key with the `read:plugins` scope.